Watching for unexpected patterns is an in-the-moment safety check in Claude Cowork. It doesn't require the user to validate every command Claude runs. It does call for stopping the task in two situations: when Claude is touching files or sites the user never mentioned, and when the scope is creeping past what was requested. A sense that "something feels off" counts as a real signal and deserves attention.